**Docker Compose and Kubernetes compared: email setup for self-hosted Claude Managed Agents**

Both deployment types use the same `mail` settings for risk detection alerts. They differ in where the settings, the SMTP password and a private certificate authority are stored.

**Settings.** On Docker Compose, the `mail` section goes in the settings file. On Kubernetes, it belongs under `config` in the existing `server` block. Helm drops all but the last of two same-named blocks without an error, so a second `server` block is unsafe.

**Password.** Docker Compose reads `CMA_MAIL__PASSWORD='your-password'` from `.env`. The value is single-quoted, an embedded single quote becomes `\'`, and a backslash can't end the password or come right before a single quote. Kubernetes keeps the password in the `cma-server-keys` Secret, or in the Secret named by `server.secretName`, and `earlierNames: true` also changes the names. You read the password with `IFS= read -rs SMTP_PASSWORD`, pipe it base64-encoded in a `data` patch to `kubectl -n cma-server patch secret cma-server-keys --type merge --patch-file /dev/stdin`, and run `unset SMTP_PASSWORD`. The patch preserves the other keys and prints `patched`.

**Certificate authority.** In both cases, add to an existing trust file when there is one: the file named by `SSL_CERT_FILE` in `.env`, or the `ca.pem` of the ConfigMap in `server.trustedCA.configMapName`, which other connections can use. Without one, Docker Compose needs `ca.pem` beside `docker-compose.yml`, `chmod go+r ca.pem`, the `/etc/cma-server/ca.pem` mount uncommented (and added to the `cma-server` service's own `volumes:` list, if present), and `SSL_CERT_FILE=/etc/cma-server/ca.pem` in `.env`. The file copy and YAML edits recur at each upgrade, before the new stack starts. Kubernetes needs `kubectl -n cma-server create configmap cma-trusted-ca --from-file=ca.pem` with the value set to `cma-trusted-ca`.

Restart the server afterward. A restart fails a check that is running.